Claude Code for R&D and Claude Cowork for everyone else: that split is how about 1,500 employees at one North American cybersecurity company use Claude as their default way of working, according to a Claude Enterprise case study from Anthropic that names AWS as partner. The company sells an AI Security platform that finds and classifies data wherever it lives and knows which identities and AI agents have a path to it. That company is Cyera.